Some tool calls in Claude Code reach a point where a permission decision is needed. A user who wants their own handler to run automatically at exactly that point, whether it is a shell command, an HTTP endpoint, an MCP tool call, an LLM prompt or a subagent, registers it as a hook on the `PermissionRequest` event.